The volunteer who handles publicity for a community theater has an audience spread across many networks. Some patrons follow on Facebook, the cast shares on TikTok, and a few supporters have moved to Bluesky and Mastodon. Before trying any tool, he needs to know whether it reaches the smaller networks too.

The Claude marketplace listing for the plugin Social Media & Scheduling - Automations.app names 12 platforms for its posts: Instagram, Facebook, LinkedIn, TikTok, YouTube, X (Twitter), Threads, Pinterest, Bluesky, Snapchat, Reddit, and Mastodon. All four of the theater's networks appear there. According to the listing, the plugin turns a website URL, article, or launch into two weeks of posts for these platforms, so he could use the theater's website URL as the input.